An entire conversation squeezed into one giant blob is a bad sign in the claude-api skill's full eval viewer, as are absent turns and `{"type": "tool_use", ...}` shown as literal text. A healthy example in the Transcripts tab separates user bubbles from assistant bubbles, folds the system prompt into a collapsible card, and gives tool calls and tool results their own cards. The difference comes from the format emitted by one part of the eval runner, its trace writer.